When one clinical document exists in both a text version and a binary version, the tool an agent calls determines which one it receives. The binary rendition is chosen by `save_document_for_extraction`, the tool that saves files for external extraction, whereas the text rendition is chosen by `get_document_content`. This selection rule belongs to mcp-server-fhir, the SMART-on-FHIR MCP server bundled in the `healthcare` plugin of anthropics/healthcare.